To test its routing logic, a spreadsheet-formula assistant needs a fixture that looks like a client whom Anthropic has approved for zero data retention (ZDR). The first draft guesses at a flat yes/no flag at the top of the record, and it matches nothing that the Claude API returns.

For an approved end customer, the user profile retrieved by ID contains this structure:

```json
{
  "programs": {
    "efs": {
      "features": {
        "data_retention_exemption": {
          "status": "active"
        }
      }
    }
  }
}
```

The data retention exemption is a feature nested under the `efs` program, so the parser descends through `programs`, `efs`, `features` and `data_retention_exemption` to reach `status`. The test suite should also cover another status value and a response with no status at all, because both cases mean the end customer stays in the workspace with 30-day retention.